**Which rules cover a listed Claude connector, and what "verified" leaves out**

Two documents govern every connector (MCP server) in Claude's catalog, with no exception for either label: the Anthropic Software Directory Terms and the Anthropic Software Directory Policy. Some of those connectors are marked as community and others as verified, and a person choosing between them should know that the verification process doesn't amount to a security audit. The catalog that lists both types is the Connectors Directory.